# Where Enterprise Frontier Safeguards on Amazon Bedrock gets configured

Enterprise Frontier Safeguards (EFS) is available in beta on Amazon Bedrock. An organization that wants it on Bedrock works with AWS from the first step. AWS grants access and AWS is where the setup happens. The Claude Console plays no part in either, so an administrator who searches the Console for a way to turn on EFS for Bedrock traffic is looking in the wrong place.

This division also decides which instructions to read. The setup procedure is in AWS's guide at https://docs.aws.amazon.com/bedrock/latest/userguide/anthropic-efs-enterprise-data-controls.html. The same AWS guide is the reference for three related topics on Bedrock: storage, keys, and Safety Cases. Anthropic has other EFS pages, but they describe the Claude Console, which is why a Bedrock customer should take those topics from AWS.

The AWS guide covers setup for an organization that uses EFS on Bedrock itself. A company that intends to offer EFS to its own customers has a different path, laid out in Anthropic's guide titled "Offer Enterprise Frontier Safeguards on Amazon Bedrock."

The beta status has a practical consequence. While the beta lasts, certain controls and the data retention on Bedrock may not match what Anthropic's EFS guide says. AWS is the party that can supply details about those differences, so questions about Bedrock's behavior during the beta go to AWS.